**Is BLEU usable for evaluating Claude's legal summaries?**

*A colleague suggested BLEU for our Claude API summaries of legal documents. I thought BLEU only worked for translation.*

BLEU was originally developed for machine translation, but it can be adapted to summarization tasks. The score measures the precision of n-gram matches between the generated summary and reference summaries, where an n-gram is a run of consecutive words.

A higher BLEU score tells you that Claude's summary contains phrases and terminology similar to the reference. If your team wants sublease summaries to use the same vocabulary as its expert-written ones, BLEU speaks to that question. Its emphasis differs from ROUGE, another overlap metric, which focuses primarily on recall and content coverage. Both can be part of the evaluation you run before taking a prompt to production.